Anthropic's answer-format measurement compared three final-answer instructions on a 20-issue triage job, using Claude Sonnet 5 with prompt caching on in August 2026. Each figure is the mean of three runs. Against the original two-line answer, a one-line answer used 39% fewer output tokens and cost 13% less per run. A memo with six headed sections produced six times the output tokens of the two-line answer and cost 2.8 times as much as the one-line answer. `max_tokens` was 700 for the two short formats and 3,000 for the memo, and no response reached its cap.